**Browser and computer toolsets: bring your own environment**

The browser and computer toolsets in Claude's Python and TypeScript SDKs (beta) connect Claude to an environment that the developer provides. The SDK ships no browser, no desktop, no ready-made driver and no URL policy. The driver is the code that operates the browser or desktop, and there are two ways to get one: take it from a partner integration or implement it yourself. The URL policy, the check run before each `navigate` to a URL, is also yours to write.